An esports tournament platform uses Claude Models on Google Cloud (Google managed) for an organizer-facing chat and a match-recap generator. Everything lives in the same project as the team's internal experiments. The developer's plan for offering Enterprise Frontier Safeguards (EFS) to tournament organizers lists a new organization plus one project per feature.

That plan has more parts than EFS asks for. On Claude Models on Google Cloud (Google managed), end customers, meaning the company's own customers, are served from a separate project instead of an external organization. Offerings classified as promptable and those classified as non-promptable can share that project. The developer creates one separate project and runs both the chat and the recap generator from it. If the recap generator is non-promptable, the company asks its account team which requirements apply before creating any user profiles, because it runs on a cloud platform.